On the train to campus, a 2L realizes her casebook is at home. She remembers the name of the assigned Evidence case and asks herself whether typing the name is as good as having the opinion.

The case-brief skill in Anthropic's claude-for-legal law-student plugin treats the two inputs differently. With pasted case text, it extracts the holding, rule and reasoning from what is in front of it and does so confidently. With only a case name, it works from knowledge, which the skill says is worth a lot less. In that situation it tells Claude to mark every line it is unsure of with `[UNCERTAIN: specific reason]`, to strongly recommend confirming against the actual case before the brief goes into an outline, and to say so if it doesn't know the case well enough.